**Max number of hooks my skills can register in Claude Code?**

Since Claude Code 2.1.304, released on October 19, 2026, the cap has been 1,024 hooks and 16,384 matcher characters per session. Both limits are counted per source of skills, and a source means a repo, your own folder, or a plugin. All the skills from one source share that allowance, so it is not 1,024 hooks for each skill. If one plugin ships many skills, add up their hooks and the characters in their matchers across the whole plugin to see whether you fit under both numbers.